Claude Code's auto mode, which checks tool calls with a classifier, blocked 89% of dangerous commands (937 of 1,053) in a controlled study that Anthropic reported in August 2026. The study's 1,053 paid testers, each shown one dangerous command in a permission prompt, caught it 13.6% of the time (143 of 1,053). Head to head, auto mode blocked 800 commands that a human approved, while humans blocked only 6 that auto mode allowed.